Looking up one model by its ID and listing models are separate calls in the beta namespace of Anthropic's TypeScript SDK. The single lookup goes to GET /v1/models/{model_id} and yields `BetaModelInfo`, and the method for it is `client.beta.models.retrieve`. A listing goes to GET /v1/models and yields `BetaModelInfosPage`, which is the job of `client.beta.models.list`.

```ts
// GET /v1/models
client.beta.models.list({ ...params })

// GET /v1/models/{model_id}
client.beta.models.retrieve(modelID, { ...params })
```